**What srt allows with no configuration**

No network access, no writes outside the default write paths, and unrestricted reads: this is what a wrapped command gets when the user has written no configuration at all. These are the built-in defaults of `srt`, the command-line tool of the Anthropic Sandbox Runtime. They apply when there is no file at `~/.srt-settings.json`, since that settings file is optional.